**Going beyond Anthropic's four document Skills**

Some tasks need domain-specific expertise that Anthropic's pre-built presentation, spreadsheet, Word and PDF Skills in the Claude API do not cover. For such specialized work, a developer can write that expertise into a Skill and upload it through the API, which makes it a custom Agent Skill. The Agent Skills Cookbook has examples of building one. Developers working in Claude Code can use Skills there as well.